A managing director asks a team member to write the slide explaining why a client should pursue a merger. The team member knows the reasons but is unsure how to open each bullet.

Three openings for strategic rationale are listed as preferred phrasing in the IB Terminology Reference, an investment banking (IB) language guide that belongs to the ib-check-deck skill of the pitch-agent plugin in Anthropic's anthropics/financial-services repository. They are "Compelling strategic fit driven by...", "Attractive value creation opportunity through..." and "Synergy potential of $Xm from [specific sources]". The first two trail off so that the writer completes them with the actual drivers. The third has two blanks: a dollar figure in place of X, and the specific sources from which the synergies come.